**Why a redirected Ruby request arrives without its API key**

A request that starts at an `http` URL and is redirected to `https` on the same host loses its API key along the way when it comes from the Anthropic Ruby SDK release for Claude API version `2026-10-21`. So does a request redirected to any other origin. Two behaviors combine to cause this. The key now lives in the `Authorization` header as a bearer token, and `Authorization` is the header that the Ruby SDK strips whenever a redirect it follows changes origin.